**Branch on the HTTP status, not only on the code prefix**

Error handling that treats every `resumption_` code as a 400 will mishandle one case. A 529 error can carry such a code too, and the correct response to it is a resend of the same resuming request with the same resumption token. If the Claude API serves that resend, it is billed, and server tools may execute again. In the Resumable Messages beta on Claude Platform, the code in question is `resumption_token_check_unavailable`.